Anthropic's Claude Cowork Product Guide includes the tip "Review before you ship." It states that Claude Cowork accelerates a user's work but doesn't replace the user's judgment. Users should therefore read what Claude Cowork produces before sending it, publishing it or acting on it. The guide asks for particular care with anything that contains numbers, names, citations or financial implications.